**Q: Two Claude Managed Agents examples I've seen disagree. One passes `model` as text, the other as an object. Which is out of date?**

Neither; the agent's `model` field accepts both. A bare model ID string is enough when you have nothing to tune:

```json
{"name": "Log reader", "model": "claude-opus-5-6"}
```

The object form, `{id, speed?, effort?, inference_geo?}`, is for setting any of those three options:

```json
{"name": "Log reader", "model": {"id": "claude-opus-5-6", "effort": "high"}}
```

`effort` takes `low`, `medium`, `high`, `xhigh` or `max`. `speed` enables fast mode on a model that has it, as in `{"id": "claude-opus-5-5", "speed": "fast"}`. `inference_geo` pins the geography serving the agent's model requests to `"us"` or `"global"`, and it returns a 400 on a model that doesn't support geographic pinning.